Two colleagues at a board-game publisher disagree about a rules-explainer bot. One points to Anthropic's Global-MMLU figures, which express each language's zero-shot score as a percentage of the same model's English score. He argues that Claude Opus 5.6 beats Claude Sonnet 5.6 in Italian because 99.3% exceeds 99.0%. The other wants to launch Spanish before Korean on Claude Opus 5.6 because 99.6% exceeds 99.0%.

Neither argument holds. The scores are meant for comparing languages within one model, not for ranking models against each other, since each model is measured against its own English baseline. Differences of less than about 1 percentage point are also within measurement noise, which covers the 0.6-point Spanish–Korean gap.

A sound reading stays in one column and looks for larger gaps, such as Claude Haiku 5.5 scoring 98.1% in Spanish and 87.0% in Yoruba.